A biotech startup's screening service has blocked unwanted Claude prompts for months. An Owner now wants uploads inspected too and plans to flip the switch this week. The developer notes that the service has rules for prompts only and approves any event type it does not recognize.

That fallback is the recommended one for an AI security server in Inference hooks, the Claude Enterprise-only feature where Anthropic requests allow or deny verdicts. It has a side effect here. With **Check files** on, Anthropic sends each checked upload as a file frame. A server with no rules for that frame treats it as unknown and allows it, so every file proceeds.

Order matters for this rollout. The developer first adds and deploys rules for the file frame, returning `"action": "deny"` for uploads that should be refused. Only afterward should the Owner turn on **Check files**.